Ingrid joins an open-source project whose shared Claude Code settings switch off claude.ai connectors. She wants them on for herself, so she writes the opposite value in her project local file, which normally outranks the shared one. The restriction stays in place.

The key is `disableClaudeAiConnectors`, one of a few security keys that depart from normal precedence. For these keys Claude Code honors the restrictive value from any settings file. A `true` in the project's `.claude/settings.json` therefore stays on, even though her `.claude/settings.local.json` says `false`. For a few security-sensitive keys, a stricter value from a lower level is honored even over a managed value.

Adding `false` at a higher level won't help Ingrid. She can run `/status` to see which files loaded, then ask the maintainers about changing the `true` in the shared file.